Anthropic's AI-native SDLC playbook (August 2026) argues that code is no longer the bottleneck in the software development lifecycle (SDLC). In its account, the traditional SDLC was designed to maximize efficiency in an era when writing and implementing code was the most time-consuming and expensive stage, which it says is no longer the case. The traditional controls also assume that humans perform every step. PRDs, estimation rituals and product security reviews existed to force alignment during what could be weeks, months or quarters of development work.